**Q: What kinds of alert monitoring can I set up with Claude Tag?**

There are three patterns for watching monitors with Claude Tag in Slack, and the wording of your `@Claude` prompt determines which result comes back:

1. **A scheduled check** that posts on a recurring basis, with one line per service.
2. **A single alert's diagnosis**, requested by replying in the thread where that alert landed.
3. **A standing watch** that compares the dashboard with its last known state and posts only changes.

Pick the first for a regular status post, the second when an alert has just fired, and the third when you want investigation started before anyone asks. All three need a Monitoring connection in the channel, such as Datadog, Sentry or PagerDuty.